Before any research is handed to an AI, a scientist can settle two questions: how the collaboration will work, and which data feels comfortable to share. Answering them produces personal rules for sharing and an understanding of the different ways to collaborate with AI. Claude Academy's beta course AI Fluency for Scientists covers this planning first, under the title "Lay the groundwork."